**Relation filters and boolean logic in the Linear GraphQL API**

Relation filters in the Linear GraphQL API nest: the condition on a related object is written inside the relation's name, as in `{ team: { key: { eq: "ENG" } } }`. The linear-api skill's reference in anthropics/claude-tag-plugins also lists `and` and `or`, which each take an array of filter objects. Top-level fields placed in one filter object are implicitly AND'd.

```graphql
{ team: { key: { eq: "ENG" } } }
{ and: [ {...}, {...} ] }
{ or: [ {...}, {...} ] }
```